Verifying a proposed fix is faster than understanding a bug and writing the fix yourself, Anthropic argues. A frontier model can usually supply that proposal for a finding raised by a scanner or by static application security testing, though this does not remove the need for review. Moving to memory-safe code can work the same way, with an LLM porting a self-contained module from C to Rust, tests included, and a reviewer confirming the two are equivalent. Anthropic presents this under "Patch generation" in "Preparing your security program for AI-accelerated offense."